After a server error, an overload or a lost connection, a failed reply in VS Code offers Try again as of Claude Code 2.1.334. A message waiting in the queue can be handled with Remove, Edit or Send now. Selecting part of a reply brings up Quote and Side question, and Mermaid diagrams come with Show source. A session waiting on the user after they switched away is marked "Needs input" in the history. Each of these belongs to the extension's new look, whose command menu now offers "Turn off new look…".